House policy at a boatyard says every caller of the token endpoint needs its own registered app entry. The administrator opens the form for the repair-scheduling agents and reaches for the deployment's URL as the ID.

That value isn't allowed. For workload authorization grants, the JWTs that a self-hosted Claude Managed Agents deployment signs and trades for access tokens, a client is registered only if the OAuth authorization server requires one, and then with these settings:

- It uses `private_key_jwt` under the deployment's key set.
- Its ID is something other than the deployment's issuer URL.
- It is allowed only the JWT bearer grant type.

The client's assertion has the authorization server's issuer URL as `aud`, and its `exp` is 150 seconds after its `iat`. The server accepts each `jti` once. The administrator then gives the client ID to the deployment's operator.